**`Bash` or `Agent`: which tool starts the eval runner**

`Bash` is the tool that launches the eval in each round of `/claude-api hillclimb`, the loop that improves a Claude-powered app by changing it and re-scoring it on a fixed eval. One call runs the eval command directly with this setting:

```
run_in_background: true
```

An `Agent` subagent should not be wrapped around the runner. Evals take anywhere from minutes to hours, so backgrounding leaves the conversation open, and a completion notification arrives on exit. One-shot headless `-p` runs are the exception and use the foreground.